Core Maintainer approval is required for three kinds of decision in the Model Context Protocol (MCP) Inspector V2 Working Group. Additive spec changes need Working Group consensus first and Core Maintainer approval afterwards. Breaking or fundamental spec changes follow the same path and additionally need wider review. Expanding the scope of the Working Group requires Core Maintainer approval as well.